Adding a calendar tool at turn eight of a Claude API conversation involves no change to `tools`; every request resends that array as the first request had it. The new tool travels in one appended system message. In Python, with `messages` as the history list:

```python
messages.append({
    "role": "system",
    "content": [{
        "type": "tool_addition",
        "tool": {
            "type": "tool_definition",
            "definition": {
                "name": "list_events",
                "description": "List calendar events on a date.",
                "input_schema": {
                    "type": "object",
                    "properties": {"date": {"type": "string"}},
                },
            },
        },
    }],
})
```

Revising an existing tool's description or schema uses the same message with that tool's name. The beta header that enables this is `inline-tools-2026-09-15`.